**Per-item sharing compared with workspace-level security boundaries**

Anthropic's article "Building effective human-agent teams" (June 24, 2026) contrasts two ways of deciding what AI agents on a team can read. The choice matters because, according to the article's first lesson, agents build their understanding entirely from searchable text: Slack, code, docs and meeting notes. Private messages, hallway conversations and restricted documents give them no context.

| | Per-item sharing | Workspace-level security boundaries |
|---|---|---|
| Unit of decision | One doc or Slack channel at a time | Entire Slack workspaces, meeting transcripts and doc libraries |
| Daily experience | Humans and agents face questions such as "Is this agent allowed to see that thread?" | Context flows to every teammate inside the boundary, human or AI |
| Anthropic's assessment | Soft boundaries that are difficult to navigate | More access, less confusion about what can be shared with whom, and decision fatigue removed |

Anthropic uses the second approach, with a small number of clearly defined boundaries, and it reports three rewards from the resulting transparency. Agents that can read decisions from team meetings won't propose tasks or projects that were deprioritized. Agents that can see product specs beyond their own team can recommend patterns that succeeded for others. And since agents read enormous volumes of text far faster than humans, they routinely surface relevant work that people would have missed.

Some interactions are sensitive and must stay between a single human and AI. For those, Anthropic points to a direct message to @Claude with Claude Tag, or to the Claude.ai and Claude Cowork applications. These reach private information through the user's personal MCP connectors, and the conversation and anything shared with the agent remain private.